During synchronous plugin installation, where a `-p` run waits for plugins before its first query, Claude Code by default stays in the stage that includes adding marketplaces until that stage is done. You can put a limit on it. After the limit passes, Claude Code proceeds to load plugins from whichever marketplaces it has added by then. The limit is given in milliseconds through the environment variable `CLAUDE_CODE_SYNC_PLUGIN_INSTALL_TIMEOUT_MS`.

```json
{
  "env": {
    "CLAUDE_CODE_SYNC_PLUGIN_INSTALL_TIMEOUT_MS": "20000"
  }
}
```